A sports-statistics app is moving to a new cloud provider, and its developer wants the existing Claude workspace to use an encryption key created there in place of the old one. No setting offers the swap.

With customer-managed encryption keys (CMEK), which live in your own key management service, a workspace or organization can't switch to a different key or go back to having none. On Claude Platform, the way forward is to create a new workspace with a different key, or with no key, and move traffic to it. The old key shouldn't be deleted while its data is needed, because Anthropic can't recover data protected by a deleted key.

Claude Enterprise has no equivalent route: within the organization, there's no way to change keys or stop using CMEK.